The owner of a screen-printing shop wants one short Python script that takes the text of a bill from the blank-shirt wholesaler and prints its number, date, total, items and customer as separate values.

Structured outputs on the Claude API suit this, because Claude's response follows a schema supplied with the request. The Anthropic Python SDK accepts a Pydantic class for that purpose. Import `BaseModel`, define `Invoice`, create the client, call `client.messages.parse()` and print the result:

```python
import anthropic
from pydantic import BaseModel


class LineItem(BaseModel):
    description: str
    quantity: float
    unit_price: float


class Invoice(BaseModel):
    invoice_number: str
    date: str
    total_amount: float
    line_items: list[LineItem]
    customer_name: str


client = anthropic.Anthropic()
invoice_text = "Invoice #881\nDate: 2024-03-02\nCustomer: Ink Lab\n40 shirts at $3.00 each\nTotal: $120.00"

response = client.messages.parse(
    model="claude-opus-5-6",
    max_tokens=4096,
    output_format=Invoice,
    messages=[
        {"role": "user", "content": f"Extract invoice data from: {invoice_text}"}
    ],
)

print(response.parsed_output)
```

The class itself is passed as `output_format`, and `parsed_output` holds the extracted invoice.